A finance student has read a long company profile and is unsure whether she learned what she was supposed to. One way to test it comes from the initiating-coverage skill in Anthropic's financial-services repository, which defines what a reader should understand after a successful Task 1 (Company Research) document.

Five things should be clear. The first is what the company does and how it makes money. The second is the quality and track record of the management team. Third comes the company's competitive position, fourth the size of the market opportunity, and fifth the key risks to consider.

She can try to explain each of the five aloud. If she can describe the business and its rivals but cannot say how large the market is, the document has missed one of the skill's success criteria. Reader understanding is the last of six such criteria.